**Which Anthropic invoices include the extra 10% in Japan**

April 1, 2026 is the date that matters for a Japanese customer working out what an Anthropic plan costs. All invoices from that day forward carry an additional 10% on top of the plan price, whichever plan the customer has. The added amount is Japanese consumption tax (JCT), which Anthropic levies under Japanese consumption tax law.